**`McpSetServersResult`**

`McpSetServersResult` is the result of a `setMcpServers()` operation in the TypeScript Agent SDK. It carries two arrays of MCP server names, `added` and `removed`, and an `errors` record of strings. The `setMcpServers()` promise doesn't resolve until newly added stdio, HTTP and SSE servers have connected or failed. As a result, the tools of every server that connected are available on the next turn.

```typescript
type McpSetServersResult = {
  added: string[];
  removed: string[];
  errors: Record<string, string>;
};
```